`AnyUrl`, imported from pydantic, is the type that wraps a resource URI when a Python Model Context Protocol (MCP) client asks a server for a resource. The client holds the URI as a string, converts it with `AnyUrl(uri)`, and passes it to the session's `read_resource` method:

```python
from pydantic import AnyUrl

result = await self.session().read_resource(AnyUrl(uri))
```

The call is asynchronous and is awaited, and `result` holds the server's response for that resource.